**Q: How do I switch the coding part of Claude Desktop on 3P on or off for everyone?**

Use `isClaudeCodeForDesktopEnabled` in the managed configuration of Claude Desktop on 3P (third-party). The app labels it "Allow Code". It enables Code, the surface of the app where Claude writes and runs code.

The key takes a boolean and defaults to `true`, so Code is enabled if you leave the key out. It has been available since version 1.2581.0. To turn Code off, set it to `false`:

```json
{
  "isClaudeCodeForDesktopEnabled": false
}
```